The legacy usage and cost reports of Anthropic's Admin API, the API that manages an organization, are `GET /v1/organizations/usage_report/messages` and `GET /v1/organizations/cost_report`. They are still supported but curl-only, meaning that they are called with raw HTTP and aren't in the SDKs. The Usage and Cost Analytics API is a distinct API, which the SDKs expose as `.analytics.usage` and `.analytics.cost` under `client.beta.organization`.